Rachel Bloch Mellon, Head of AI Engineering at Descript, said the Underlord agent "might make a pro user who produces five videos a week much more efficient." She called it "an even bigger unlock" for two other people: the teacher who wants engaging content for students but lacks time to learn complex NLE (non-linear editing) software, and the time-constrained small business owner who wants to elevate brand messaging. For Descript's team, the most meaningful impact is expanding who can make videos.